**What does prompt caching cost on Claude Opus 5, and is my 300-token system prompt long enough to cache?**

A 300-token prompt is too short. On Claude Opus 5 (`claude-opus-5`), the minimum cacheable prompt length is 512 tokens. For prompts that meet that minimum, these rates apply per million tokens (MTok):

| Operation | Price |
| :-- | :-- |
| 5-minute cache write | $6.25 / MTok |
| 1-hour cache write | $10 / MTok |
| Cache read | $0.50 / MTok |

For comparison, regular input on Claude Opus 5 is $5 / MTok. Both kinds of write cost more than that base rate, while a read costs a tenth of it. These figures belong to Claude Opus 5, and cache read rates differ by model.